**How does the Claude API decide which OpenTelemetry destination gets a given span?**

By workspace. A destination is an OTLP endpoint plus authentication, and each one covers a set of workspaces. The API looks at the workspace where the request or Managed Agents session runs and sends its spans to every enabled destination that covers that workspace.

Suppose a session runs in a workspace named Billing. One enabled destination is set to All, a second enabled one has Billing under Selected, and a third excludes Billing with All except. The first two both receive the session's spans, and the third receives none of them.